A developer who works with several Claude API keys may need to know which organization a given key is associated with. Any Claude API response answers that question: since February 10, 2025, the response headers have carried the organization ID tied to the key that made the call. The header to read is named `anthropic-organization-id`.